At Code with Claude London, the session on building an AI-powered murder mystery game business with Claude includes a tax topic alongside its material on narratives and PDF kits. Its description says that it covers cross-border compliance for VAT (value-added tax), automated with a Claude Code agent. The session's URL title is "From idea to income: how I built an AI-powered murder mystery game business with Claude."